**Q: Finished my html-plan HTML. What command turns it into one shareable file?**

Run the packer, `pack.mjs`, which is part of the html-plan plugin in the anthropics/claude-plugins-community repository and needs `node`. Its usage line is:

```
node runtime/pack.mjs plan.html [--root <repo>]… [-o out.html] [--lint-only] [--artifact] [--quiet]
```

The packer inlines the runtime and any local images into the page and writes the result as `plan.packed.html`. Everything in square brackets is optional, and the `…` after `--root <repo>` means that option can be repeated. Before you publish or share the packed page, check the list that pack prints at the end of the files whose code is now inside it.